# Inventory and threat model in Anthropic's Level 1 cyber workshop

Anthropic presents its workshop "Cyber at the Frontier, Level 1: Defend at the Speed of AI" as a response to a change in how fast attacks arrive. By its account, attackers now run AI agents, and a public patch that once took weeks to be followed by a working attack is now followed by one in hours. Two of the workshop's hands-on parts come before any scanning, and both use Claude.

The first, "know what you have", produces a systems inventory, which is a map of what an organization runs. Participants build it with Claude, and it captures two things about every system: what that system runs and who owns it.

The second is named "threat model first". Here the participant has Claude ask the questions. Claude conducts an interview and then drafts a threat model, which is kept short. Anthropic describes the model's job as telling participants which findings matter. In the workshop's listed order, this part comes just before "find and fix", where participants read findings from the Claude Security plugin.

Neither document is presented as finished when the session ends. In its list of what attendees leave with, Anthropic describes the outcome as "A systems inventory and a threat model, started".